When does a Rust developer learn that a Claude API request lacks a required parameter? At compile time, before the program ever runs, because the incomplete code is rejected. Each parameter is set through its own method, with names like `model()`, `max_tokens()`, `messages()` and `system()`. This behavior belongs to the Anthropic Rust SDK (beta), and the methods are chained on `MessageCreateParams::builder()`.